**`SDKAssistantMessage.timestamp`**

`SDKAssistantMessage.timestamp` is an ISO-8601 timestamp on assistant messages in the live stream of the Claude Agent SDK for TypeScript. Version 0.3.211 added it to match `SDKUserMessage`. Older emitters omit the field, so a consumer should fall back to the time at which it received the message whenever `timestamp` is missing.